**I'm Organization Admin on our main Claude API org, but a sister org is linked to it in the Verification Portal and I'm not an admin there. Is admin on the main one enough to apply from a vendor's link?**

It isn't. Applying from a software vendor's link in the Verification Portal, Anthropic's site for applying to programs such as Enterprise Frontier Safeguards (in beta), takes three things:

- Organization Admin in your company's organization on the Claude API. Individual accounts can't apply.
- Organization Admin in every organization already linked to that one in the portal.
- A sign-in that uses a work email address on your company's domain.

You meet the first requirement. The linked sister organization is the gap, since the applicant needs the role there too.